When research falls under an assurance that the Office for Human Research Protections (OHRP) has approved for federal wide use, the institution has to report any unanticipated problems promptly to OHRP itself. That is how the NIH/FDA clinical trial protocol template in Anthropic's clinical-trial-protocol skill, in the anthropics/healthcare repository, explains the duty. The template traces it to the Department of Health and Human Services regulations at 45 CFR 46.103(a).